# Forum thread: "My Claude Fable 5.1 lead agent still waits. Did I break something?"

**Question**

My coding agent has Claude Fable 5.1 as the lead, delegating to subagents. I changed the tool that starts a subagent so it returns immediately. In many transcripts the lead starts a subagent and then waits for it anyway. Is my harness wrong?

**Accepted answer**

Waiting alone is not evidence of a bug. Claude Fable 5.1 often waits for its subagents even when nothing forces it to. The time you save comes from the other runs, where the lead carries on with different work, so compare average completion time and not individual transcripts.

Two parts of the harness are still worth checking.

First, look at how results travel. Your start call ends before the subagent has produced anything, so the output can't come back through that call. Your harness should hand it to the lead in a later `user` message once the subagent's result is ready.

Second, confirm that the lead has a separate tool it can call to wait for a result. An immediate-return start tool should be paired with one. It covers cases such as a lead that needs a subagent's test report before deciding on its next edit.

**Follow-up from the asker**

Both are in place. My token usage hasn't moved, though.

**Reply**

That fits. On coding tasks, letting the Claude Fable 5.1 lead continue lowers average time to completion, while token usage, cost, and quality remain similar.